A greenhouse-monitoring backend is built on Python's `asyncio`, and its maintainers want to add an agent that checks a weather site and adjusts a desktop irrigation program. They need toolset classes that suit asynchronous code.

Anthropic's Python SDK has an async class for each toolset:

- `BetaAsyncAbstractBrowserToolset20260801` for the browser toolset, through which Claude navigates, reads, and interacts with webpages.
- `BetaAsyncAbstractComputerToolset20260801` for the computer toolset, through which Claude receives desktop screenshots and uses the mouse and keyboard.

Both toolsets are in beta, and the SDK's Python toolset guides cover these async classes. The team still supplies the browser, the desktop, and the driver code that operates them. Using an async class doesn't add parallelism within a toolset, since calls on one toolset run one at a time.